**Open-ended output and the coding assistant**

Open-ended output describes an offering on Claude Platform whose end customers, your product's own customers, can get Claude to produce almost anything: code, essays, or a video of any scene, for example. Paired with open-ended instructions, it makes an offering promptable. A coding assistant shows the pairing. People ask for anything, so the instructions are open, and they receive the code Claude writes, so the output is open too.